Fatima's company installed a proxy that inspects encrypted traffic, and now Claude Code fails instantly with a certificate error. She is puzzled, because other network trouble usually shows a retry countdown first.

The immediate failure is deliberate. Claude Code leaves most TLS certificate validation failures out of its automatic retries and surfaces them on attempt one, so the certificate setup can be repaired without delay. Typical causes are a TLS-inspecting proxy like hers, an absent `NODE_EXTRA_CA_CERTS` bundle, or a certificate that has expired. Before v2.1.199, Claude Code spent its entire retry budget on such failures before reporting them.

Transient TLS conditions are handled differently: a handshake timeout, for example, is still retried. Fatima should work on the certificate configuration, starting with whether the `NODE_EXTRA_CA_CERTS` bundle is missing.